A new certificate authority (CA) and proxy server certificate land in `data/` when setup is rerun on a Docker Compose install of a Claude Enterprise MCP tunnel. The exception matters: if setup finds a CA in that directory, it keeps it. You know the run passed when `init completed successfully` ends the log. To launch it, go to the deployment directory, read the setup token with `read -rs API_TOKEN`, run `export API_TOKEN`, and then start the `setup` service:

```bash
docker compose run --rm -T -e API_TOKEN setup </dev/null
```